**Q: My Python `chat` function has always returned only the text of Claude's reply, which keeps things tidy. Any reason to change that now that I'm adding tools?**

Change it to return the full message. With tools enabled, Claude's response can include tool use blocks (requests to run a function) alongside text blocks, and a text-only return value keeps just the text portions. End the helper like this, where `params` holds the request parameters:

```python
message = client.messages.create(**params)
return message
```

Returning the object from `client.messages.create` preserves all the information Claude provides. Your conversation loop can then check the response for a tool request and append it to the history. When you only want the words, extract them with a separate helper.